A food distributor's alerting job lumps together every buyer who has "no real cap" and skips them all. That group hides two very different cases in the Spend Limits API, which serves Claude Enterprise organizations only.

Each row from `GET /v1/organizations/spend_limits/effective` gives the member's cap as `amount`, alongside `period_to_date_spend`. When `amount` is `null`, the member is unlimited. When `amount` is the string `"0"`, the member has included usage only. A job that looks for members close to their cap should treat a `"0"` cap as already at-limit and flag it, rather than drop it with the unlimited members.

The developer therefore needs three branches: `null`, `"0"`, and a positive cap to compare with `period_to_date_spend`. The call takes an Enterprise Admin API key with the `read:spend_limits` scope.